**Why the URL check and `goto` must agree about a missing scheme**

A URL policy in the Python SDK's browser toolset (beta) decides whether a `navigate` call from Claude's browser use tool goes ahead. It does not rewrite the URL. Whatever cleanup the policy performs stays inside the policy, and the driver's `navigate` method receives the text exactly as Claude wrote it, possibly with no scheme.

Take `www.iana.org` as the input to this check, which is an example and not a production policy:

```python
ALLOWED_HOSTS = ("example.com", "iana.org")
SCHEME_PREFIX = re.compile(r"[a-z][a-z0-9+.-]*:", re.IGNORECASE)

def is_allowed(url: str) -> bool:
    if url.lower() == "about:blank":
        return True
    with_scheme = url if SCHEME_PREFIX.match(url) else f"https://{url}"
    try:
        parts = urlsplit(with_scheme.replace("\\", "/"))
    except ValueError:
        return False
    host = parts.hostname or ""
    listed = any(host == name or host.endswith(f".{name}") for name in ALLOWED_HOSTS)
    return parts.scheme in ("http", "https") and listed
```

The check adds `https://` and turns backslashes into forward slashes, because browsers read `\` as `/` in web URLs. A `ValueError` from `urlsplit` counts as a refusal. The host here ends with `.iana.org` and the scheme is `https`, so the URL passes. Apart from `about:blank` in any letter case, only a listed host or its dotted subdomain over `http` or `https` passes.

The driver then runs:

```python
page = self.backend.goto(input.url, input.tab_id)
return BetaBrowserNavigateResult(url=page.url, status=page.status, title=page.title)
```

Here `input.url` is still `www.iana.org`. The `backend`, your wrapper around an automation library, therefore adds `https://` too, so that it opens the address the policy judged. Its `goto` must also handle `"back"`, `"forward"` and `"reload"`.

The SDK itself checks no scheme, so the driver has to refuse schemes such as `file:` and `javascript:` that you don't intend it to open.